An event-planning app has a lead agent that hands venue and catering searches to helper agents. Its developer reconfigured that setup on self-hosted Claude Managed Agents 0.20.0, and now has to redeploy the previous release without losing the helpers.

The setting to check is the type of each agent's `multiagent` configuration. If the type is `multiagent_20261001`, the old release either refuses that agent's sessions or drops its subagents, which are the helpers here.

There are two fixes, depending on the agent:

* **It has subagents:** change the `multiagent` type from `multiagent_20261001` to `coordinator`.
* **It has no subagents:** remove `multiagent` from the agent.

The planning agent has helpers, so it moves to `coordinator`. The developer makes these edits while 0.20.0 is still running, ahead of the redeploy.